**Fetching one chat's history from the command line**

To pull the messages and file metadata of a single chat from a terminal, you need the chat's ID and a compliance API key. The key travels as a Bearer token, and the request also carries the version header `anthropic-version: 2026-10-21`. With both values stored in environment variables, the request looks like this:

```bash
curl https://api.anthropic.com/v1/compliance/apps/chats/$CLAUDE_CHAT_ID/messages \
    -H 'anthropic-version: 2026-10-21' \
    -H "Authorization: Bearer $ANTHROPIC_COMPLIANCE_API_KEY"
```

This is a GET request to Anthropic's Compliance API, and the endpoint it reaches is called Get chat messages, whose path template is `/v1/compliance/apps/chats/{claude_chat_id}/messages`.